A cloud scheduled task that pauses for approval, or completes without using a connector's tools, may be responding to how the member's Claude Enterprise custom role is configured. Tasks scheduled on the member's own computer, apart from Claude Code routines, behave this way too after Claude Desktop has been brought up to date. The setting that can cause it is the per-call confirmation level on the role's Connectors tab, "Always ask."